Not every Model Context Protocol (MCP) server lets Claude Code set up OAuth automatically. A server without support for Dynamic Client Registration can require pre-configured OAuth credentials, such as the client ID and client secret of an app you created with that server. The sign that you have hit this case in Claude Code is an error like "Incompatible auth server: does not support dynamic client registration."